**Questions and answers: what the TRES Finance swap repricing skill will and will not change**

*What is the skill?* `tres-asc845-swap-reprice-skill` belongs to the TRES Finance plugin for Claude Code. It reprices the inflow legs of swaps to match the outflow legs under ASC 845, so that a clearing account nets to zero.

*Can Claude apply the new values without asking?* No. The skill instructs Claude never to run mutations without explicit user confirmation. After the user confirms, Claude executes `setManualFiatValue` on each inflow subtransaction, drawing the variables from the file `reprice_mutations.json`.

*Will Claude reprice every transaction in scope?* Not always. A transaction whose outflow `fiatValue` is null is skipped and flagged. One whose outflows total $0 is skipped as well, since no value exists to propagate.

*What happens when a subtransaction sits in a locked period?* The skill has Claude warn the user. To proceed, the user must unlock the period via `deleteLockedPeriod`, apply the changes, and then re-lock it via `createLockedPeriod`.

*Is there a faster option than individual mutations?* TRES Finance has `setBatchManualFiatValue`, which accepts a list called `ids` and a Float called `newUnitValue`. It computes each value as `newUnitValue * amount`.

*When is that batch mutation appropriate?* Only when all subtransactions in the batch should carry the same unit price. If it is preferred for speed, the skill's instruction is to group inflows by asset where a uniform per-unit price applies.